Reading a benchmark score properly means knowing which settings were left untouched. In Anthropic's internal defect-search runs, thinking was on and the model itself picked the moments to think, because that is the platform default for Claude Managed Agents. Effort, the setting that trades cost for intelligence, stayed at the per-model default for the two lower-cost models. A result at `medium` therefore belongs to Claude Haiku 5.5's default, and a result at `high` belongs to the default of Claude Sonnet 5.5.